**Q: I switched my Claude API calls to `claude-opus-5-6` and started getting 400 errors. A colleague says it might be about data retention. Can a retention setting really fail a request?**

It can. Claude Opus 5.6 requires 30-day data retention, unless your organization is eligible to use this model with zero data retention. When a Claude API request doesn't meet that requirement, the response is a 400 error. Retention is therefore one cause to rule out, particularly if your organization uses zero data retention, because eligibility for Opus 5.6 is the condition that counts. Organizations on zero data retention, and those reaching the model through a cloud platform, should check the model-specific data retention requirements before using Claude Opus 5.6.